Making architecture decisions without ambiguity is the goal behind one learning objective that Anthropic sets for developers working with Claude Code on Google Cloud's Vertex AI. To support such decisions, a technical webinar sets out to clarify feature availability between Claude Code and Vertex AI. That session, which features speakers from Google Cloud and Anthropic and can be watched on demand at claude.com, is titled "Ship Code Faster with Claude Code on Vertex AI".